**Q: Which video model does QuickDesign's UGC pipeline use by default, and why that one?**

The default is `seedance-2.0-r2v`, Seedance 2.0 reference-to-video. The QuickDesign skill (anthropics/claude-plugins-community) says it is the only currently active model supporting all four primitives that the method depends on:

1. Reference labels (`@Image1`, `@Image2`), which anchor identity and setting without verbose verbatim descriptions.
2. Audio reference (`audio_urls`), which locks voice character across segments without TTS (text-to-speech) chains.
3. An integer duration grid of 4–15s, matching natural speaking-segment lengths.
4. A reasonable price for iteration, about 440–520 credits per 11–13s segment with audio.

The skill says its model picker should be updated when a new model with the same primitives arrives, and it assumes Seedance 2.0 R2V until then.